**A user asked for their calendar and their unread mail, and Claude called both of my tools at once. Is that a bug, and how do I reply?**

That's normal. One response from the Claude API can request several tools, each through a `tool_use` block that carries the input for the call.

Handle all of them before continuing the conversation. Run the calendar tool and the mail tool with the inputs Claude supplied, collect both results, and send them back together in a single `user` message. Don't answer one call and ignore the other, and don't split the results over separate messages. If one of the tools fails, its result carries `"is_error": true` and an informative error message.